Amara configured her cluster so that developers can keep working with Claude for a while after a restart begins. Yet Kubernetes still kills the pods at 90 seconds, long before that period ends.

She runs a Claude Code self-hosted environment, in public beta on Team and Enterprise plans, and set `--defer-shutdown-max-min <n>` on its runners, the processes that execute cloud sessions. The flag, which requires Claude Code v2.1.238 or later, makes a runner keep serving its sessions for up to `n` minutes after the first signal before the drain, its graceful shutdown.

The stop timeout, meaning how long the supervisor waits after `SIGTERM` before killing the runner, must also cover that time before the drain starts. With the flag set, the runner prints a larger number after its `This runner needs up to` startup line. Amara sets `terminationGracePeriodSeconds` to at least that larger number. On Docker Compose, the setting is `stop_grace_period`.